A new grants associate at a housing charity isn't sure how to word his request. He wants a funder report drafted, with no invented numbers, and he plans to explain any overspending himself.

The `/grant-reporting` skill in Claude for Nonprofits, used in Claude Cowork, fits the task, and this sample prompt covers each of his concerns:

```
We owe [funder] a report on our grant. Can you draft it using their form, show the source of every figure, and leave a placeholder where a number is missing? I'll write the reason for any line where we spent more than we planned.
```

He swaps `[funder]` for the funder's name and shares the report form, the award letter, the period's outcomes, and spending by budget line. A placeholder is a bracketed marker showing where he must supply the missing number.